A computer science student finds her coding session behaving oddly and wants help working out why. On-screen animation also distracts her, and she is curious how much work each delegated task really took.

Claude Code 2.1.30 brought an answer to each. The new `/debug` command is there for Claude to help troubleshoot the current session, so she can type it when something seems wrong. A reduced motion mode was added to the config. Results from the Task tool gained three metrics: token count, tool uses and duration.

The release also changed `/model`, which she might use while investigating. Before 2.1.30 the command was queued. Since 2.1.30, `/model` executes immediately instead of waiting in the queue.